How big should the pictures on a slide be? A graduate trainee assembling her first investor presentation has a revenue chart, a peer table and a product photo, and no instinct yet for their scale. The formatting standards of the pitch-deck skill, which belongs to the Pitch Agent plugin in Anthropic's anthropics/financial-services repository, set a minimum sizing principle for each kind of visual.

Charts should occupy a substantial portion of their designated area, meaning the part of the slide set aside for them. Tables have a stricter rule: they fill the designated section width completely. Images are sized appropriately for their context and are never thumbnail-sized. So the trainee would enlarge the chart until it takes up a substantial share of its area, widen the table to both edges of its section, and give the photo a size that suits its role on the slide.